# Before you reorder these four lines

A developer tidying a TypeScript agent may want to merge or shuffle the `stop_reason` tests below. They guard a streaming tool runner from the Claude API SDK (`client.beta.messages.toolRunner`, beta, with `stream: true`), the helper that executes Claude's tool calls.

```typescript
class TruncatedToolInput extends Error {}

for await (const messageStream of runner) {
  const message = await messageStream.finalMessage();
  const hasToolUse = message.content.some((b) => b.type === "tool_use");
  if (message.stop_reason === "refusal") break;
  if (hasToolUse && message.stop_reason === "end_turn") break;
  if (hasToolUse && message.stop_reason !== "tool_use" && message.stop_reason !== "pause_turn") {
    throw new TruncatedToolInput(`tool input cut off by ${message.stop_reason}`);
  }
  if ((message.stop_reason as string) === "schema_enforcement_failed") {
    throw new TruncatedToolInput("output never matched the schema");
  }
}
```

*Keep the position.* The tests sit in the outer loop body, directly after `finalMessage()`, because exiting there prevents the runner from executing the turn's tools.

*Keep the two `break` lines first.* The third test is broad: it matches any turn with a tool call whose stop reason is neither `tool_use` nor `pause_turn`. Placed on top, it would throw for refusals and `end_turn` turns as well.

*Do not delete either `break`.* A `refusal` can sever a `tool_use` block partway through its input, so that turn's tools must not run. After a fallback, an `end_turn` turn may still carry the refused model's call, which must not run either.

*Keep the custom class.* Both throws use `TruncatedToolInput` so that a surrounding `catch` can recognize a deliberate stop and rethrow it. A plain `Error` would look like a retryable stream failure, and the turn would be re-issued.

A turn that clears all four tests proceeds as usual.